A freelance game designer is about to write a loop that requests long quest dialogue from Claude Fable 5.1 in pieces and glues them together. He copied `max_tokens=4096` from an older example and assumes that no reply can be longer.

The loop is probably unnecessary. `max_tokens` limits the length of a single response in the Claude API, and 4096 is the value set in a Claude Cookbook notebook published May 8, 2024, which runs on the legacy Claude Haiku 4.5. Current models (Claude Opus 5.5, Claude Sonnet 5.5, Claude Fable 5.1 and Claude Haiku 5.5) accept much larger values, up to 128K output tokens, so a single request usually suffices.

He should raise `max_tokens` first. Should a reply still be cut off, he can send a new user turn such as "Continue exactly where you left off." Ending the request with an assistant message returns a 400 on current models.